A van leasing firm's agent lists retired vehicles for sale. The developer's rule is short: if the "ask the fleet manager" tool came back with a yes in the session, the listing may go live.

That yes proves less than it seems in Claude Managed Agents (beta, header `managed-agents-2026-04-01`) with async tools, where the agent calls tools from scripts. The asking tool is a custom tool, and a script can send a custom tool's result itself. In any environment, all it needs is a call that can use a credential that the API accepts for `user.custom_tool_result`. A result that reads "approved" may never have come from the fleet manager.

The developer should not treat the result as proof of approval. The code that publishes the listing should check an approval record filled from the fleet manager, and credentials should stay away from scripts, which can act with any credential that their calls can use.